**Deciding what an MCP tool should tell Claude to do next**

Three failures in a meeting-room MCP server need three different instructions. A wrong hour format, 2 sent where the tool expects 14, is something Claude can correct itself. A booking request for a holiday needs a new date, which only the staff member can choose. An outage of the booking API is beyond both Claude and the staff member, so trying again later is the sensible advice. An author unsure which instruction belongs in an error message can sort the case by asking who is able to fix the problem: Claude, the person, or neither.